**When the fix for a plugin belongs in Git**

Editing the Git repository is the way to alter or remove a Claude Enterprise plugin that came from one. An upload or a deletion made outside the repository would be reversed the next time the contents synchronize, so uploads are not possible and the Plugins API does not delete these plugins. The restriction applies to any synchronized marketplace, meaning a plugin container with source `github`, `gitlab` or `public_git`.